Some prompt rules stay unchanged when the support-desk subagents of anthropics/single-agent-loop-kit fold into the main agent. Dates are still written like "October 3". Device logs are still handled by treating ERR lines as the ones that matter and WARN lines as informational, in five sentences without pasted log lines. The allowed return reasons remain too, though the 2026-10-09 plan would rather see them as an enum on the `create_return` tool. The as-tool run's `PLAN.md` traces these rules to `shipping.md`, `diagnostics.md` and `returns.md`.